**Q: I've maintained open source projects for years, and waiting periods feel like bureaucracy to me. What's the reasoning behind minimum timelines for advancing in the Model Context Protocol project?**

The waiting periods exist for security and trust-building. SEP-2148, "MCP Contributor Ladder" (created 2026-01-15, status Final), which defines MCP's contributor roles and advancement criteria, gives four reasons:

- Trust is built through behavior demonstrated over time.
- Security risks increase when privileges escalate rapidly.
- Understanding the project deeply takes sustained engagement.
- Behavior patterns only become visible over longer periods.

These timelines are floors that establish eligibility for consideration, and an exception needs explicit Core Maintainer approval with documented rationale. The SEP is kept as a historical record of the accepted design, so later changes do not appear in it.